Merged code is not enough to show that AI is paying off in engineering; customers also have to see the live product sooner. Faster delivery of customer value, an effort that draws on design and cross-functional support alongside engineers, is what DoorDash treats as "the ultimate success metric." The phrase comes from co-founder and CTO Andy Fang, in conversation with Claude Code creator Boris Cherny for the Office Hours series.